**Our worker process lives in the agent's cloud sandbox. Is it on the migration list?**

*We never wrote Claude API calls in our scripts. All we do is start a self-hosted worker in a Managed Agents cloud sandbox with `limited` networking, so I left it off the list.*

Add it. Running a self-hosted worker inside the sandbox is one of the setups that the Claude API restrictions on limited sandboxes affect in Claude Managed Agents (beta). The restrictions apply when `allowed_hosts` lets code in the sandbox reach `api.anthropic.com` and that code calls the Claude API. The remedy is to move affected calls out of the sandbox. A worker that runs without errors now may still be affected, because some errors reach sandboxes in stages.